**We have several Google Cloud projects. When self-hosted Claude Managed Agents calls Claude there, which one gets the bill?**

The project named in `project_id` does: calls are both made in it and billed to it. That setting is part of the `inference:` block for Claude Models on Google Cloud (Google managed), whose provider value is `vertex`:

```yaml
inference:
  provider: vertex
  region: us-east5
  project_id: my-project
```

Replace `my-project` with the project that should carry the charges. Fill in `region` too, because it is required. It accepts either a location of Google Cloud's Agent Platform that offers the models you use, as `us-east5` illustrates, or the value `global`.